**Q: Does the enterprise-search `search` skill just paste my query unchanged into every connected tool?**

It does not. In Anthropic's enterprise-search plugin, the `search` skill has Claude write a targeted sub-query for each available source, using that tool's native search syntax. The filters in your query are translated along the way. For chat, `from:` maps to the sender, `in:` maps to a channel or room, and dates map to time-range filters. For email, `from:` again maps to the sender and dates to time-range filters, while `type:` maps to attachment filters or subject-line searches as appropriate. So one question can become a channel-limited search in your chat platform and a subject-line search in your email tool.